Code written against Anthropic's Safety Cases API (beta, within the Compliance API) may assume that every closed case has a `status.reason`, that times carry fractions of a second, and that `updated_at` moves when a Safety Notice, one of Anthropic's messages, names the case. None of those assumptions carries over to the bucket in your own cloud account. There, the reason may be `null`, timestamps are whole seconds, `created_at` may be slightly earlier, and only a write by Anthropic changes `updated_at`. These are the rules for Safety Case files.